A tech lead named Tomas is reviewing a proposed change on the train. Some lines in the plan begin with a symbol, and he wants to know which ones describe new work, which describe code going away, and which describe something being altered.

The plan was made with the html-plan plugin from the anthropics/claude-plugins-community repository, and its line-based blocks share one convention. A line that starts with `+` is added or proposed, a line that starts with `-` is removed, and a line that starts with `~` is changed. In this excerpt from a `doc-calls` block, which shows changes as call trees, the composer is changed, the menu is new and the old queue call is removed:

```
~ <Composer/>              @ web/src/composer/Composer.tsx:41
+   <**SendLaterMenu**/>   @ web/src/composer/SendLaterMenu.tsx:12
-   legacyQueue(message)   @ web/src/composer/queue.ts:30
```